**A sudden 404 on a workshop resource**

A resource that starts returning a 404 without warning has a probable cause, according to the CLAUDE.md of the Eval-Driven Agent Development workshop in anthropics/cwc-workshops: Claude is running in a different terminal. The remedy is to load `ANTHROPIC_API_KEY` from a saved copy. Claude is told to make that copy itself, taking the key from its environment, because a reopened terminal can lose it. It leaves the copy alone if one with a key is already there. The place where the key is saved is the `.env` file.